**I've been treating the chat updates as my history of hillclimb rounds. Is that the real record?**

The chat message is only a one-line headline, such as "v3 test 0.71 -> 0.74, change: <one line>". The per-round record for `/claude-api hillclimb`, the loop that improves a Claude app against a fixed eval, is the status table. That table lists every round with its change, scores, performance and cost. It is written at the top of `narrative.md` after every round and kept current. Because it lives in a file, it stays on disk even when the run is headless and no one is reading chat. To check what happened in any round, open `narrative.md` and read the table at the top.